The Canva connector, listed in the Claude marketplace on claude.com, includes six tools for finding and reading Canva designs:

- search-designs
- get-design
- get-design-pages
- get-design-content
- search
- fetch

These are the first six of the 17 tools on the connector's listing. Note that search-designs and search appear as two separate entries.